**Q: My agent's prompt covers security, docs and everything else, and some subtasks are simply too hard for it. What patterns does Claude Managed Agents offer?**

Those are two problems, and Claude Managed Agents (beta) has a pattern for each.

For the overloaded prompt, use specialization. Rather than packing every capability into one agent, route work to agents whose system prompts and tools focus on a domain, such as a security agent or a documentation agent.

For the hard subtasks, use escalation: consult a more capable agent or model on just that subset of complex work. When the thing you want to consult is a model, give the session an advisor, which the session's primary thread can ask for guidance mid-turn. Advisor models are not available on Amazon Bedrock.